Eager to see her fix ship, a hobbyist notices a branch in the public anthropic-sdk-python repository whose name suggests the upcoming version, and she wonders whether aiming her pull request there would be faster.

That branch is `next`, and it is closed to manual work. In the public repository `next` is a release branch that only automation writes to: release-please, the release automation, runs there and merges `next` into `main` at a release. The repository's CLAUDE.md tells contributors not to open a PR against `next`, and not to merge or push to it by hand. Her pull request should target the default branch, which in the public repository is `main`.